**Q: First time doing this on Google Cloud Storage. My activate call returned `storage_verification_failed`. What's the procedure from here?**

That code, in `error.details.error_code` on a 400 error, means a check on your bucket failed when you activated External Storage (customer-owned storage for Enterprise Frontier Safeguards, beta) through the Admin API. Handle it in this sequence:

1. Read each `message` in `error.details.failed_checks` and do what it says.
2. If the fix has you apply the setup again, wait 10 minutes.
3. Send the activate request again.

One case changes the last step. If a `message` tells you to create new External Storage, activate the new one instead of the one that failed.